A consulting firm's tooling team wants to know how often staff use Claude inside spreadsheets, slide decks, documents and mail. Their prototype works, but a house rule keeps anything built on beta endpoints out of production.

The prototype reads the Compliance API local session endpoints, which cover sessions on users' machines. On September 24, 2026, those endpoints left beta for Claude for Microsoft 365 sessions in Excel, PowerPoint, Word, and Outlook, which are the four applications the firm cares about.

These sessions are identified by the `product_surface` field, whose values begin with `office_agents`. Because that string is a prefix, the team should test whether the value starts with it and should not compare for equality. The September 24 change named only these Microsoft 365 sessions, so the prefix also marks which records the change covered.